Marisol teaches piano from her home and has started using Claude to draft lesson plans. One of her students, who is sixteen, asks whether he can sign up for his own account to get help with music theory homework between lessons.

He can't. Claude, Anthropic's consumer product, is only available to people over 18. The requirement appears right at the start: anyone setting up a Claude account has to confirm during setup that they are 18 or over. Marisol could make that confirmation when she created her own account because she is an adult, but her student cannot truthfully make it. She tells him that a Claude account of his own isn't open to him at sixteen.